Juro's MCP server for Claude, listed in the Claude marketplace as Juro contracts, has a broad intended audience. Juro addresses it to "any business user who needs to work with contracts or their data." For such a user, the server offers a way to reach contract intelligence directly from Claude.